To override one built-in tool of a Claude Managed Agents agent from Go, choose the union arm named after that tool and point it at the tool's params type. The file tools use `OfRead`, `OfWrite` and `OfEdit`, the pattern-matching tools use `OfGlob` and `OfGrep`, the shell uses `OfBash`, and the web tools use `OfWebFetch` and `OfWebSearch`. All are arms of `BetaManagedAgentsAgentToolConfigParamsUnion`. A `configs` item for URL fetching looks like this, with its fields elided:

```go
BetaManagedAgentsAgentToolConfigParamsUnion{OfWebFetch: &anthropic.BetaManagedAgentsWebFetchToolConfigParams{...}}
```